The "any other domain" rule for redirect URIs applies to a live Sign in with Claude app (beta) when a new URI isn't local and isn't under the same proven domain as the homepage or a registered redirect URI. Adding it starts a review. Both the new URI and the homepage must be on a proven domain, meaning one verified by DNS record in the Claude Console. People can usually still sign in meanwhile, but they see the homepage's hostname in place of the app's name and logo.